`__SYSTEM_PROMPT_DYNAMIC_BOUNDARY__` is a line that can appear in the text passed to Claude Code's `--system-prompt` flag. Version 2.1.334 changed how it is handled on Bedrock, Agent Platform, Foundry and gateways, or when experimental betas are off: in those cases the text above the line gets its own cache breakpoint. The marker is written as follows:

```
__SYSTEM_PROMPT_DYNAMIC_BOUNDARY__
```